`thread.update` is one of two ways to replace a value that a resume would reuse on an Anthropic Ruby SDK message thread (beta); the other is passing the value to the call that resumes. A resume continues a reply that stopped early. Replace each param separately and `extra_headers` as a whole. If a runner resumes, call `thread.update` before `thread.tool_runner`. Giving `runner.params` the value it already has doesn't replace it. `fallback_credit_token` and other `request_options` are not reused. The API can reject a resume that changes request fields, including which user profile, workspace and MCP servers it uses.